**Registering all Zoom Video SDK for Web listeners in one class**

To set up many event listeners for the Zoom Video SDK for Web in one place, the Zoom plugin's guide groups them into eight categories: connection, participant, video, audio, share, chat, recording and device. Every handler is a class method attached with `.bind(this)`, and a single `init()` call registers them all. The class that does this is `ZoomEventHandler`, which is created from `client` and `stream`. Below are one of its setup methods and the way the class is started:

```javascript
setupRecordingEvents() {
  this.on('recording-change', this.handleRecordingChange.bind(this));
}
```

```javascript
const eventHandler = new ZoomEventHandler(client, stream);
eventHandler.init();
```